The ClickFunnels connector for Claude provides eleven tools. In alphabetical order they are `create`, `current_workspace`, `describe_category`, `destroy`, `fetch`, `list`, `list_workspaces`, `read_action`, `switch_workspace`, `take_action` and `update`. The connector appears in the Claude marketplace and links Claude to a user's ClickFunnels account so that the user can work with business data conversationally.